**Electron Meeting Embed (Zoom plugin)**

Electron Meeting Embed is a use case in the Zoom plugin, a partner-built Claude plugin kept in the anthropics/knowledge-work-plugins GitHub repository. It sits under the plugin's general skill, in the file `partner-built/zoom-plugin/skills/general/use-cases/electron-meeting-embed.md`. The use case covers one job: embedding Zoom meetings inside a desktop application built with Electron. The wider plugin helps with planning, building and debugging Zoom integrations, and this flow is its route for the Electron desktop case.